Two colleagues at a real-estate startup are splitting up work on virtual home tours. Dana writes the React Native mobile app, and Kofi runs the server. They need to settle which side signs the credential that lets a buyer's phone enter the video call.

According to the video-sdk skill in the Zoom plugin, a partner-built Claude plugin in Anthropic's knowledge-work-plugins GitHub repository, signing is the backend's job. Its recommended flow for React Native Zoom Video SDK integrations has the app join a session using a backend-signed JWT token, and the call that performs the join is `joinSession(joinConfig)`.

Kofi's server signs the JWT token. Dana's app uses that token when it joins with `joinSession(joinConfig)`, which in the skill's sequence comes after `initSdk` and `addListener(EventType...)` and before any helper operations.